An earlier event can become readable after a later one in a Claude Managed Agents session with async tools, a beta feature. A client that reconnects and continues from its last-read position could therefore pass over an event that wasn't readable before, including a call that needs an answer. The reconnect procedure avoids this gap by listing the threads first and then reading each thread's events from the very beginning.